**Questions and Answers: Meeting Defaults in the Zoom Plugin's Examples**

Two functions in the Zoom plugin's "User and Meeting Creation Chain" use case (Anthropic's knowledge-work-plugins repository) fill in missing meeting values. `createMeetingForUser` sends the meeting request to Zoom, and `provisionUserWithMeeting` creates a user and then calls it.

**Which timezone applies when none is given?**
That depends on the entry point. Called directly, `createMeetingForUser` uses 'UTC'. Through `provisionUserWithMeeting`, the fallback is 'America/Los_Angeles':

```javascript
const meeting = await createMeetingForUser(user.id, {
  topic: meetingInfo.topic || `${user.first_name}'s Meeting`,
  type: 2,
  startTime: meetingInfo.startTime || new Date(Date.now() + 3600000).toISOString(),
  duration: meetingInfo.duration || 60,
  timezone: meetingInfo.timezone || 'America/Los_Angeles'
}, accessToken);
```

**What if the topic or start time is missing?**
`provisionUserWithMeeting` names the meeting after the new user, as "<first name>'s Meeting", and starts it one hour ahead, written as an ISO string.

**Do the functions agree on anything?**
Both default `duration` to 60. Type 2, a Scheduled meeting, is the default in `createMeetingForUser` and the fixed value in the chained function.

**What meeting settings come by default?**
`createMeetingForUser` sets `host_video: true`, `participant_video: true`, `join_before_host: false`, `mute_upon_entry: true` and `waiting_room: true`. A caller changes any of these by passing `meetingInfo.settings`.

**What comes back from the meeting call?**
From Zoom's response, `createMeetingForUser` hands back the meeting's `id`, `topic` and `start_time`, the links `join_url` and `start_url`, the `password`, and the host's identifiers `host_id` and `host_email`.